Email, keys, the alarm code and the vehicle should all be tested on the day before a new employee starts; the morning of their first day is not the time to do it. That advance confirmation is ranked as the single highest-value item on the onboarding checklist by the onboarding reference of the hiring-screener skill, which Anthropic ships as part of its Small Business plugin.